`user.define_outcome` is the Claude Managed Agents (beta) user event that defines an outcome for the agent to work toward. Ordinary input travels in a different event, `user.message`, whose content can be text, an image, or a document. A third user event, `user.interrupt`, stops the agent while it runs. That interrupt has a limit: it ends no workflow run.